**Opus-only shop. Which versions can have a foreign account's thinking dropped over standing?**

Three of them: Claude Opus 5.6, Claude Opus 5.5, and Claude Opus 5. On a request to any of these, the API can drop a thinking block (Claude's reasoning from an earlier turn) that a different account produced, if that account isn't in good standing anymore. The request doesn't fail, and the model answers without that block's reasoning.

Claude Opus 5 is the easy one to overlook. It isn't among the nine models with preserved thinking, yet the good-standing rule names it alongside the two newer Opus versions.